Existing wrappers do not forward methods that are added to a trait later. Because of this, the Anthropic SDK for Rust restricts what a release may add to any trait its callers implement: each added method needs a default body, and that default must be safe as a fallback. When the addition is a capability of the transport, the CLAUDE.md of anthropics/anthropic-sdk-rust routes it through `send`.